"Login" and "setup" work as nouns or adjectives, and "signup" works as a noun, but none of the three should serve as a verb. For the action, the correct spellings are "log in", "set up" and "sign up". These pairs appear in the preferred terms list of the brand-review skill from Anthropic's Marketing plugin, which advises brands to keep such a list of terms to use and incorrect alternatives to avoid.